# Worked example: a `/build-status` row in Claude Code

This JavaScript mod (a Claude Code plugin whose code hooks events) adds a `/build-status` command that puts the line `Build: passing` at the end of the terminal transcript. It needs Claude Code v2.1.314 or later. The text is fixed for brevity, and a real mod would draw its own result.

```javascript
export function register(on) {
  on('session.start', async ($, e, next) => {
    await $.command.register({ name: 'build-status', description: 'Show the build status' })
    return next(e)
  })

  on('command.run', { command: 'build-status' }, async ($) => {
    const placed = await $.ui.place({ id: 'build-status' })
    return placed.isPlaced ? {} : { text: 'Build: passing' }
  })

  on('ui.render', { component: 'Placed' }, async ($, e, next) => {
    if (e.props.plugin !== $.plugin.name || e.props.id !== 'build-status') return next(e)
    const { Text } = $.ui.resolve(e)
    return Text({ children: ['Build: passing'] })
  })
}
```

The second and third hooks match the two steps of showing a row. The `command.run` hook places it by calling `$.ui.place` with an `id`, and the `ui.render` hook draws it at the `Placed` render site.

When the terminal draws the row, `placed` is `{ isPlaced: true, requestId }` and the command returns `{}`. In any other case `isPlaced` is `false`, and `reason` explains why with a string such as `no attached surface draws placed rows yet`. Reaching the limit on how many rows a mod can have at one time is another possible reason. The command then replies with the same words as text, so the user still gets an answer.

The `if` line in the last hook matters because that hook is called for the rows of every mod, and another mod can choose the same `id`. Comparing both `e.props.plugin` and `e.props.id` keeps this mod from drawing someone else's row, which it passes on with `next(e)`.